`get_weather` is a typical example of a user-defined tool definition for the Claude API. It gets the current weather for a location. Its `input_schema` is an object with two string properties: `location`, which holds a city and state and is the only required input, and `unit`, which an `enum` limits to `celsius` or `fahrenheit`.

```json
{
  "name": "get_weather",
  "description": "Get current weather for a location",
  "input_schema": {
    "type": "object",
    "properties": {
      "location": {
        "type": "string",
        "description": "City and state, e.g., San Francisco, CA"
      },
      "unit": {
        "type": "string",
        "enum": ["celsius", "fahrenheit"],
        "description": "Temperature unit"
      }
    },
    "required": ["location"]
  }
}
```